**Worked example: repairing a personal security command**

A developer wants a Claude Code slash command, a saved Markdown prompt, for security reviews in every project. That calls for a personal command. Such commands live in `~/.claude/commands/`, are available in all projects, carry the label "(user)" in `/help`, and suit personal workflows and cross-project utilities.

The first draft reads:

```markdown
This command will review your code for security issues.
You'll receive a report with vulnerability details.
```

The command-development skill in Anthropic's plugin-dev plugin gives this text as its example of an incorrect command. Once `/command-name` is invoked, the file's content is what Claude receives as instructions, and this draft only tells the user what will happen. Commands are written for agent consumption, so the developer recasts it as a directive and adds YAML frontmatter:

```markdown
---
description: Review code for security issues
allowed-tools: Read, Grep, Bash(git:*)
model: sonnet
---

Review this code for security vulnerabilities...
```

The `allowed-tools` line combines two patterns. Specific tools are listed by name, as in `Read, Write, Edit`, and `Bash(git:*)` permits Bash for git commands only. A third pattern, `*`, allows all tools, but the skill says that it is rarely needed.

The `model` line selects the model that executes the command. Removing it would make the command inherit from the conversation. The developer chose `sonnet`, which the skill suggests for standard workflows. Its other suggestions are `opus` for complex analysis and `haiku` for fast, simple commands.